Whenever a build breaks, a bot posts to the team's Discord, and Fatima copies the error into Claude Code by hand. She wants Claude to hear about the failure without her relaying it.

Claude Code Channels fit this. Channels push events from a chat app like Telegram or Discord, or from your own server, into Claude running on your machine in the CLI. They are best for reacting to external events such as CI failures or chat messages, where the trigger is an incoming event and not a person opening a session.

Fatima sets it up by installing a channel plugin, or by building her own channel if she wants events to come from her team's server. Remote Control is a different tool, meant for steering in-progress work yourself from claude.ai/code or the Claude mobile app.